# Choosing the Right Delete Skill Version Request for Your Platform

Deleting a skill version with the Claude API's beta Delete Skill Version endpoint works on four platforms. In all four curl examples the URL ends in `/v1/skills/$SKILL_ID/versions/$VERSION`, the method is `DELETE`, and the `anthropic-version` header is `2026-10-21`. The host and the credentials differ, so pick by where you reach Claude.

**If you call the Claude API directly,** send your API key as a bearer token:

```bash
curl https://api.anthropic.com/v1/skills/$SKILL_ID/versions/$VERSION \
    -X DELETE \
    -H 'anthropic-version: 2026-10-21' \
    -H "Authorization: Bearer $ANTHROPIC_API_KEY"
```

**If you use Claude Platform on AWS,** sign the request with SigV4, the AWS request-signing scheme that curl applies through `--aws-sigv4`. The region appears in the host name, and the workspace ID travels in a header:

```bash
curl https://aws-external-anthropic.$AWS_REGION.api.aws/v1/skills/$SKILL_ID/versions/$VERSION \
    -X DELETE \
    -H 'anthropic-version: 2026-10-21' \
    --aws-sigv4 "aws:amz:$AWS_REGION:aws-external-anthropic" \
    --user "$AWS_ACCESS_KEY_ID:$AWS_SECRET_ACCESS_KEY" \
    -H "x-amz-security-token: $AWS_SESSION_TOKEN" \
    -H "anthropic-workspace-id: $ANTHROPIC_AWS_WORKSPACE_ID"
```

**If you use Google Cloud (Anthropic managed),** place the project and workspace in the URL and use a gcloud access token as the bearer token:

```bash
curl https://claude.googleapis.com/v1/projects/$ANTHROPIC_GOOGLE_CLOUD_PROJECT/locations/global/workspaces/$ANTHROPIC_GOOGLE_CLOUD_WORKSPACE_ID/invoke/v1/skills/$SKILL_ID/versions/$VERSION \
    -X DELETE \
    -H 'anthropic-version: 2026-10-21' \
    -H "Authorization: Bearer $(gcloud auth application-default print-access-token)"
```

**If you use Microsoft Foundry,** the resource name is part of the host, the path begins with `/anthropic`, and the key goes in an `api-key` header:

```bash
curl https://$ANTHROPIC_FOUNDRY_RESOURCE.services.ai.azure.com/anthropic/v1/skills/$SKILL_ID/versions/$VERSION \
    -X DELETE \
    -H 'anthropic-version: 2026-10-21' \
    -H "api-key: $ANTHROPIC_FOUNDRY_API_KEY"
```